**Logging the Claude API statuses that have no dedicated clause (Python)**

A Python handler around `client.messages.create(...)` might treat only a 404 (`anthropic.NotFoundError`) and a 429 (`anthropic.RateLimitError`) specially. A 400 or a 500 still needs somewhere to go, ideally with its status and text recorded. Adding `except anthropic.APIStatusError as e:` below those two clauses collects every other non-2xx response, and `print(e.status_code, e.message)` shows the details. Calls where the network failed before any response reach `anthropic.APIConnectionError` instead.